A sales director habitually copied the legal department on business emails, and the company's litigation manager now finds many of them withheld. The privilege-log-review skill in Anthropic's claude-for-legal litigation-legal plugin reserves its "confidently not privileged" mark (❌, recommend removal) for unambiguous cases:

- no attorney involved anywhere
- business advice with a lawyer CC'd, since copying legal doesn't make it privileged
- underlying facts, which aren't privileged, though communications about facts can be
- a copied third party who is clearly outside privilege, which breaks confidentiality
- attachments that are independently non-privileged

Purely business emails from the director fit the second case. If any case is close, though, the entry is not ❌. When the lawyer's CC might actually be on a legal request, or a third party might be an agent, the skill tells Claude to route the entry to the uncertain bucket, keep the designation and flag it.